An engineer building a fitness-coaching app for Windows wonders when to turn on sound: at the moment of joining a session, or afterwards.

For the Zoom Video SDK for Windows, the best practice is afterwards. Join with audio disconnected and muted, then start it in the `onSessionJoin()` callback through the `IZoomVideoSDKAudioHelper`:

```cpp
// During join
session_context.audioOption.connect = false;
session_context.audioOption.mute = true;

// In onSessionJoin() callback
void onSessionJoin() override {
    IZoomVideoSDKAudioHelper* audioHelper = video_sdk_obj->getAudioHelper();
    if (audioHelper) {
        audioHelper->startAudio();
    }
}
```

According to the Zoom plugin's video-sdk/windows skill, all official Zoom samples use this pattern. Keeping the session join separate from audio initialization gives better reliability and error handling.